**Q: Managed Agents: `web_search` vs `web_fetch`. Which do I need, and how do I enable it?**

They do different jobs in the Claude Managed Agents prebuilt toolset (`agent_toolset_20260401`). `web_search` finds pages, and `web_fetch` reads a URL. An agent that is handed a link to read needs `web_fetch`, while an agent that has to discover pages needs `web_search`. Each tool has its own entry in the toolset's `configs`, and you switch it on with `enabled: true`. This config lets the agent read URLs but not search:

```yaml
type: agent_toolset_20260401
configs:
  - name: web_fetch
    enabled: true
  - name: web_search
    enabled: false
```

Keep both entries in the list even when only one tool is on, because a bare toolset with no `configs` enables both.